"Refused whole" describes how the Claude Tag API (beta, Claude Enterprise organizations only) treats a Bundle request that both adds and removes when the organization has restricted changes, meaning it can't add repositories, plugins, credentials, or domain entries. The API doesn't carry out the removals and skip the additions. No part of the request is applied, even where a request that only removes would have been allowed.